Staff at an auction house can close bidding on a lot at any second. Their chat assistant appends the notice as an operator instruction immediately, often right after Claude has replied, and those requests come back with a 400 error.

The instruction is a `role: "system"` message, available on Claude models that accept system messages, and the Claude API restricts where it may sit. Its place is after the newest user message, and a user message carrying tool results qualifies. If Claude's turn is last, the notice waits until the next user message is in place. Violating the placement rules returns a 400.

The app queues the notice, then sends these two messages in order:

```json
[
  { "role": "user", "content": "Can I still bid on lot 12?" },
  { "role": "system", "content": "Bidding on lot 12 is closed." }
]
```